**I'm new to administering Claude Enterprise. I assumed that anyone in our organization could open the security center and look at our settings. Is that how it works?**

Not according to Anthropic's announcement of November 5, 2026, which names two roles that can open the page: an organization's Owners and its Primary Owner. The security center is a page in Organization settings, released in beta for Claude Enterprise, that displays security settings for chat, Cowork, and Claude Code next to Anthropic's recommendations. To see it, you would hold one of those two roles or work with someone who does.